Someone who wants financials, risk data and analysis on industries inside Claude can look for it in the Claude marketplace on claude.com. One listing there advertises those three kinds of material across 50,000 industries. The plugin behind that figure is IBISWorld, which a user can add to Claude from its marketplace page.